**Q: What URL do I call to edit an existing service account in my Anthropic organization?**

Send a `POST` request to `/v1/organizations/service_accounts/{service_account_id}` on the Claude API. This is the Update Service Account endpoint. The path parameter `service_account_id` is a string holding the ID of the service account you want to change, and a service account is a named non-human identity within your organization. For an ID like `svac_01SDCCSbTxrXDpWc1phhtcfK`, the full address is:

```
POST https://api.anthropic.com/v1/organizations/service_accounts/svac_01SDCCSbTxrXDpWc1phhtcfK
```

The changes go in a JSON body, where `description` and `organization_role` are the only mutable fields. Authenticate with an OAuth access token that has the `org:admin` scope, because Admin API keys are not accepted on this endpoint.